"AI Fluency for small businesses," a Claude Academy course, touches on the foundational AI Fluency concepts only lightly. Its curriculum is focused on small business use. Participants who want a deeper understanding should finish Anthropic's "AI Fluency: Framework & Foundations" course first and then begin the small business curriculum.